# Where results travel when Managed Agents work together

Some jobs are too complex for one agent working alone. Multiagent orchestration, a beta feature of Claude Managed Agents, addresses this by letting the agent that a session runs coordinate other agents inside that session. Those agents can run at the same time, each with a context isolated from the rest. This arrangement helps the quality of the output, and it can shorten the time the job takes.

Isolated contexts raise a practical question: how does one agent's finding reach the next step? The two ways of handing out work answer it differently.

**Through the delegating agent.** A subagent is an agent that receives a delegated task. Its report returns to the agent that assigned the task, which reads it and chooses the next move. Suppose three subagents each examine one module of an application. The delegating agent reads all three reports and may ask one subagent for more detail. The hierarchy stops there, because delegation goes only one level deep.

**Through a program.** With a dynamic workflow, Claude writes a program that runs many agents in phases and combines what they produce. The server executes it in the background as a workflow run. Context and results pass from one agent to another programmatically, with no direct involvement from Claude. If the three module reviews belong to a workflow, the program can hand their findings to a later phase.

The second route leaves the main session thread free. While a run proceeds, that thread can keep talking with the user and look in on one or several running workflows to report progress. The trade-off is follow-up: the agent can't message a run's threads.

On Amazon Bedrock, the `multiagent` block takes only the `coordinator` type.